Once a year, a film festival runs a script that drafts program notes for the selected films. This season it fails on its first call to the Claude API. Nothing in the code has changed, and its model is still `claude-opus-4-1-20250805`. The developer considers stepping back to an earlier Opus that once worked.

That won't help, since three Opus models are retired and no longer available:

- Claude Opus 4.1, `claude-opus-4-1-20250805`, retired Aug 5, 2026
- Claude Opus 4, `claude-opus-4-20250514`, retired Jun 15, 2026
- Claude Opus 3, `claude-3-opus-20240229`, retired Jan 5, 2026

These dates apply to the Claude API, Claude Platform on AWS, Microsoft Foundry and Claude Models on Google Cloud (Anthropic managed); Amazon Bedrock and Google-managed Google Cloud have their own schedules. The suggested replacement for Claude Opus 4.1 and Claude Opus 4 is the current Opus, Claude Opus 5.6 (`claude-opus-5-6`).